A travel-booking assistant defines tools for searching flights and hotels and also has long standing instructions. Its developer wants both reused between requests and is about to write separate handling for the tool definitions, assuming they need their own treatment.

One marker covers both. For prompt caching, the Claude API renders a request in the order `tools` -> `system` -> `messages`, and a `cache_control` breakpoint caches the rendered prompt up to the place where it sits. Because tools render ahead of the system prompt, a breakpoint on the last system block caches the tools and the system prompt together.

```json
"system": [
  {"type": "text", "text": "<booking instructions>", "cache_control": {"type": "ephemeral"}}
]
```

The same order means that a different tool in the list changes bytes ahead of `system` and `messages`, invalidating the breakpoints in both.